# Admin FAQ: Claude Code scheduled tasks on Team and Enterprise plans

Cloud scheduled tasks in Claude Code, formerly routines, are in research preview, including on Enterprise plans.

**How do runs count against usage?**
They consume subscription usage just as interactive sessions do. Current consumption appears at claude.ai/settings/usage.

**What happens at the subscription usage limit?**
With usage credits turned on, the organization's scheduled tasks can continue on metered overage. Otherwise further runs are rejected until the usage window resets. On Team and Enterprise plans an admin enables credits for the organization at claude.ai/admin-settings/usage; on other plans the setting is at claude.ai/settings/usage. Hourly run limits are separate and have no overage.

**Do tasks run while a subscription is paused?**
No, they are put on hold. After the subscription becomes active again, they have to be turned back on.

**Who changes a task's network access?**
That depends on the cloud environment. Members edit their own environments by clicking the task at claude.ai/code/routines and choosing **Edit** from the menu beside its name. **Cloud environment** sits below **Trigger**, or under **Advanced settings > General**. Clicking the cloud icon with the environment's name opens a list, and hovering over an entry reveals its settings icon. An organization-shared environment is read-only there, so an Owner changes it on the **Cloud environments** page in admin settings.

**Does the unified HIPAA configuration change this?**
Yes. Where it is applied, the default allowlist and the usual steps for adding domains don't apply. Follow the procedure for network access with the unified HIPAA configuration, and a run that starts a new session uses that change.